**`dangerouslyAllowBrowser`**

`dangerouslyAllowBrowser` is the setting that enables web browser support in the Anthropic SDK for TypeScript. Browser support is on only when this setting is explicitly set to `true`. Without it, the SDK keeps browser use disabled, which is the default. The reason for the default is to avoid exposing secret API credentials, so turning the setting on removes a safeguard for the Claude API key.